**Q: I assumed my Admin API key covers all the organization endpoints, so I was going to use it to pull a service account out of a workspace. That works, right?**

It doesn't work for this call. The Remove Workspace From Service Account endpoint in the Claude API's beta organization API (`DELETE /v1/organizations/service_accounts/{service_account_id}/workspaces/{workspace_id}`) does not accept Admin API keys. It requires an OAuth access token that carries the `org:admin` scope.

There are two ways to obtain such a token. One is to log in with the `ant` command and request the scope:

```bash
ant auth login --scope org:admin
```

The other is a workload identity federation (WIF) rule. Whichever route you choose, send the resulting access token as the bearer token in the request's `Authorization` header.